**What columns should a month-end close tracker have if I follow Anthropic's close-management skill?**

The close-management skill, part of the finance plugin in Anthropic's knowledge-work-plugins GitHub repository, has Claude track every close task on a close status dashboard with six attributes: Task, Owner, Deadline, Status, Blocker and Notes. The owner is a person or a role. The deadline is written as Day T+N, where T+1 is the first business day after month-end. The Blocker column says what is blocking the task if it is blocked. The template looks like this:

```
| Task | Owner | Deadline | Status | Blocker | Notes |
|---|---|---|---|---|---|
| [Task name] | [Person/role] | [Day T+N] | Not Started / In Progress / Complete / Blocked | [If blocked, what's blocking] | [Any notes] |
```